A .NET service prints the HTTP status of a Claude API message request and then needs the reply as a typed `Message`. One non-streaming request through the Anthropic C# SDK serves both needs, since a raw response can still be converted to its C# class. Import `Anthropic.Models.Messages`, make the call with the `WithRawResponse` prefix, and convert the result:

```csharp
using System;
using Anthropic.Models.Messages;

var response = await client.WithRawResponse.Messages.Create(parameters);
Console.WriteLine(response.StatusCode);
Message deserialized = await response.Deserialize();
```

The conversion step for non-streaming responses is `Deserialize()`.